**I have an agent object in Python, but I can't work out how a session knows which agent to run. Do I pass the model name again?**

The model stays on the agent. In Claude Managed Agents (beta), you create the agent with its name, model and tools, then the session refers to it by ID and version:

```python
agent = client.beta.agents.create(
    name="Task Runner",
    model="claude-opus-5-6",
    tools=[{"type": "agent_toolset_20260401"}],
)

session = client.beta.sessions.create(
    agent={"type": "agent", "id": agent.id, "version": agent.version},
    environment_id=environment.id,
)
```

The `agent` argument is an object with `type`, `id` and `version`, filled from what `client.beta.agents.create()` returned. The `agent_toolset_20260401` entry provides the built-in tools that run in the session sandbox. The session call also takes `environment_id`, and this snippet assumes you already have an `environment` object.